Every five minutes, a status wall at an airport shuttle operator fetches Claude's Slack settings and displays them. The developer worries that this polling will bury real edits in the company's change history, so he drafts a filter to strip out his own reads.

He can drop the filter. The Activity Feed, which records Claude Tag changes while the Compliance API is on, creates no event for a `GET` request to the Claude Tag API (beta, Claude Enterprise organizations only). Polling adds no rows, however often it runs.

A request that is refused before anything is stored also records nothing. If he wants a count of his reads or of those refused requests, his own client has to log them, because the feed holds neither.